When a Terraform configuration needs to see environments that have been archived, the Anthropic Terraform provider offers a switch for that on its environment listing. Turning it on makes archived environments part of what `anthropic_beta_environments` returns. The switch takes a Boolean value, is not required, and goes by the name `include_archived`.